A warehouse assistant answers stock questions by letting Claude call the company's inventory lookup. The developer's Python code makes one request and gets back a tool call with no final answer.

What is missing is a manual tool use loop on the Claude Messages API. A `stop_reason` of `tool_use` means Claude is calling a tool. The code runs the tools, appends Claude's content as an assistant message, appends the results as a user message, and calls again:

```python
def complete_tool_workflow(client, user_query, tools):
    messages = [{"role": "user", "content": user_query}]
    while True:
        response = client.messages.create(
            model="claude-opus-5-6",
            max_tokens=1024,
            messages=messages,
            tools=tools,
        )
        if response.stop_reason == "tool_use":
            tool_results = execute_tools(response.content)
            messages.append({"role": "assistant", "content": response.content})
            messages.append({"role": "user", "content": tool_results})
        else:
            return response
```

Here `execute_tools` stands for the developer's own function that runs the tools. Any stop reason other than `tool_use` ends the loop, and that response is returned as final. This loop does not support async tools.